**Q: I run ads for a small shop and I'm a little nervous about this. My understanding is that with the PaidSync plugin, Claude is supposed to get my OK before it changes anything in my ad accounts. Is that right?**

Yes, that matches how PaidSync describes its plugin. The Claude marketplace listing puts it this way: "Claude is instructed to change an account only after your yes." So the rule takes the form of an instruction that the plugin gives Claude: a change to one of your connected ad accounts, such as Google Ads or Meta, is meant to wait until you have agreed to it.